The use-case-triage skill of the ai-governance-legal plugin, part of Anthropic's claude-for-legal repository, addresses the claim "We're just piloting." It holds that a pilot touching real employee or customer data is not exempt from triage or from impact assessment. Claude is instructed to apply the same classification to the pilot, and if the conditions attached to that classification include an impact assessment, the pilot should have one too.